**Q: My shop's revenue is up 12%. Why would the growth-pulse skill hesitate to call that healthy growth?**

Because one product may be carrying the whole increase. The growth-pulse skill in Anthropic's small-business plugin tells Claude to always check whether the trend survives removing the top mover, meaning the product that changed the most. A line like "Revenue up 12%" reads as broad health, but if a single SKU accounts for all of it and the others are flat or down, the business is more fragile than the headline suggests.

The skill's good example:

```
Revenue up 12%, but entirely from one product — the summer bundle, up USD 9,800.
Every other product is flat or down. The headline is real; the breadth isn't.
```